The `getting-started` component ships with Ads by Markifact, Markifact's plugin for Claude. It teaches how to use the plugin for three things: discovering and running marketing operations, selecting connections and accounts, and working with files. Its description says to use it for onboarding or for guidance on the plugin's workflow.